Now and then, a fitness coaching app tells a user that no workout plan was generated, and a refresh moments later shows the plan after all. The backend asks for the agent's files the instant the agent goes quiet.

The cause is timing in Claude Managed Agents. Between the `session.status_idle` event and the moment output files appear in `files.list`, there is a brief indexing lag of about 1 to 3 seconds. An empty result right after that event does not prove that nothing was written, so retry once or twice. In the Python SDK:

```python
import time

for attempt in range(3):
    files = client.beta.files.list(
        scope_id=session.id,
        betas=["managed-agents-2026-04-01"],
    )
    if any(f.downloadable for f in files.data):
        break
    if attempt < 2:
        time.sleep(2)
```

This makes one attempt plus two retries. It tests `downloadable` because files mounted into the session appear in the same list.